**The `/setup-zoom-oauth` skill in the Zoom plugin**

Anthropic's knowledge-work-plugins GitHub repository includes a partner-built Zoom plugin for planning, building, and debugging Zoom integrations. The plugin offers explicit slash workflows, and each one is implemented as a skill, a file of instructions that Claude follows. One of these is `/setup-zoom-oauth`, which deals with implementing Zoom authentication correctly. Its file opens with this header:

```
---
name: setup-zoom-oauth
description: Implement Zoom authentication correctly. Use when setting up app credentials, choosing an OAuth grant, requesting scopes, handling token refresh, or debugging auth failures.
---
```

The skill is intended for two situations. In the first, authentication is the blocker. In the second, auth choices will shape the entire integration. Five topics fall within its scope: app type selection, OAuth grant selection, scope planning, token exchange and refresh, and auth debugging together with environment assumptions. A grant is the flow by which an app obtains authorization, and scopes are the permissions the app requests.

The skill gives Claude a five-step order of work. Claude first determines the app model and who is authorizing whom. It then chooses the correct grant flow, identifies the minimum scopes for the user flow, and defines how tokens are stored and refreshed. The last step carries a condition: Claude routes into the deepest relevant reference docs only after the earlier four points are clear. The skill names three primary references for that stage, called oauth, general, and rest-api.